**`span.model_request_end` and unfinished previews**

`span.model_request_end` is the terminal event of a model request in a Managed Agents thread stream. On the Claude API's beta Stream Session Thread Events endpoint with `event_deltas[]` set, it closes a preview when the model request ends early. A preview is the run of `event_start` and `event_delta` messages sent ahead of an event. An error or an interrupt ends the request without producing a final event, which leaves `span.model_request_end` as the closing marker.